A VP of sales at a fintech startup reviews a manager's 1:1 notes and wants to know what triggers each warning on a rep. The manager-report skill in the Common Room plugin (Anthropic's knowledge-work-plugins repository) sets thresholds for its coaching flags, which are for 1:1 prep only and compare a rep only with their own earlier weeks. They include:

- Dormant: no action for 90+ days according to `lastActionedAt`. The rep may have left the team, so Claude suggests checking.
- Active but not acting: page views in the window, 0 on every metric.
- Big drop: under half the rep's own average of the previous 4 weeks, not just under last week.
- Researching but not sending: sequence sends under a quarter of their own `contactsResearched`.
- Disqualifying a lot: `tasksDisqualified` more than half of `tasksMarkedDone`.

The skill calls these prompts for a conversation, not verdicts.